A deployment checklist at a car-rental chain still demands a Claude API key for every environment, including the new one whose self-hosted Claude Managed Agents server has `inference.provider` set to `vertex`. The engineer filling it in has no such key and wonders whether the launch is blocked.

It isn't. Under `bedrock`, `vertex`, `foundry`, or `gateway`, the server needs no Claude API key, and it ignores `ANTHROPIC_API_KEY`, `ANTHROPIC_AUTH_TOKEN`, and `ANTHROPIC_BASE_URL`. Only the default value, `anthropic`, authenticates with `ANTHROPIC_API_KEY`.

There is one exception. With `gateway`, model calls go to a model gateway that you run, and the server presents a key or token that the gateway accepts. If you tell the server to read that gateway key from one of those three variables, the variable is used rather than ignored.